Rules that worked for months at a podcast network begin falling through: Claude's actions arrive under tool names nobody listed, and the review service has no branch for them.

The service answers tool call frames from Inference hooks, available only to Claude Enterprise organizations. The protocol defines the fields but not the values a given tool arrives with. A tool's `tool_name`, `input` fields and `tool_info` values (who runs or provides the tool) can differ between Claude products and between conversations, and can change over time.

Two changes fix the gap. The developer picks a deliberate verdict, allow or deny, for calls that match no rule, since unseen names are to be expected. She also records what arrives and reviews it regularly, so rules are checked against real traffic. In Python:

```python
for block in frame["messages"][-1]["content"]:
    if block["type"] == "tool_use":
        logger.info("%s %s", block.get("tool_name"), block["tool_info"])
```